On Friday evening, the manager of a pet supply store wants a quick picture of the week. She would like to know how many orders came in, whether Instagram or the website brought more of them, and what one upset customer actually said to the bot.

The MyChatBot connector answers these from a Claude chat. She can ask how the shop did this week and get orders, revenue and the channels those came from. She can read any customer conversation, including the one that worried her. The connector also shows her newest leads and lets her check what the MyChatBot sales agent has learned. All of it comes from questions typed in plain English.